**Q: Steps in a RAG pipeline for Claude?**

A Retrieval Augmented Generation (RAG) pipeline has four steps:

1. Split the document into smaller pieces called chunks. A financial report might yield Strategy Outlook, Risk Factors and Balance Sheet chunks.
2. When a user asks a question, analyze what they are looking for.
3. Find the chunks that are most relevant to that question.
4. Include only those relevant chunks in the prompt to Claude.

The first step is preprocessing. The other three run when a question arrives, and the third depends on a search mechanism that you need to provide. Claude ends up seeing the question and the selected chunks instead of the entire document.